# Process Isolation for Local MCP Servers

A Model Context Protocol (MCP) server that runs on your laptop or workstation is an ordinary operating system process, launched by the host application with your account's privileges. Among the mitigations available for such a server, process isolation has the highest leverage. It changes the situation from "this server can read my SSH keys" to "this server can read an empty directory". It also keeps working after an earlier defense has failed: if your provenance checks on the publisher and package let a bad server through, the isolation is still there.

**The baseline.** Third-party servers belong in a container, for example under Docker or Podman, with no volume mounts beyond what the server needs. This does not disturb the stdio transport, in which the client spawns the server and exchanges messages over stdin and stdout. The client reads and writes the container's stdin and stdout just as it would those of a bare process.

**Other ways to isolate.** A lightweight virtual machine dedicated to development work is one alternative, and the process-sandboxing facilities of your operating system are another. Some MCP-focused runtimes and client integrations put servers in containers on your behalf. The pattern matters more than which tool implements it.

**The limits.** A container is not an impenetrable boundary. What it does is take away the access a local process has by default to your environment, your files and your keychain, and the common attacks depend on that access.

When you are unsure how far to go, put every third-party server in a container and mount only the directory it is meant to work on.